**Troubleshooting: surprises with self-hosted sandboxes in Claude Managed Agents (beta)**

The worker mentioned below is the process you operate to claim work items and run tools in your own sandbox.

**A custom tool's credential was used, although the tool is set to `always_ask`.**
Cause: the permission policy governs only whether the model's call to that tool goes ahead. Code sharing the worker's host, including the agent's `bash` commands, can get to the tool's code or credentials directly, and the policy doesn't stop it.
Fix: run the tool in a process that is unreachable from the sandbox. Do the same for custom tools that need `auto`.

**A worker on Claude Models on Google Cloud (Anthropic managed) can reach a workspace meant for another workload.**
Cause: the worker's IAM role is effective across every workspace in the Google Cloud project. Adding workspaces inside that project imposes no limit on it.
Fix: move each untrusted workload into a separate project.

**A worker lost access right after someone revoked `ANTHROPIC_ENVIRONMENT_KEY`.**
Cause: this environment service key authorizes polling the work queue and submitting results, and revocation is validated per request. It therefore takes hold the next time the worker calls.
Fix: generate a replacement key and supply it to the worker from your secrets manager.

**Old conversation content and tool outputs are still on your hosts.**
Cause: Anthropic can't enforce retention there, because content that has reached your worker sits outside its data lifecycle controls.
Fix: retain, redact or delete that data yourself.